Claude Fable 5 needs far fewer intermediate prompts than the habit of breaking a task into parts assumes, Anthropic says, so users of Claude Cowork can delegate complete jobs. When the outcome is what matters, the advice is to describe the goal and let Claude do the rest: a step-by-step prompt can confine the model to the steps the user thought of, whereas a goal gives it room to find a better path. Anthropic makes one exception. Users should still write out the steps when the process matters, for example a metric that has to be calculated the exact same way each time.